Reaching the depth limit and running in a permission mode other than `plan` each cost a Claude Code subagent one tool, and running in the foreground or background makes no difference. With a `permissionMode` of anything but `plan`, the tool removed is `ExitPlanMode`. At the depth limit, the subagent can no longer spawn others because it loses the `Agent` tool. A fork still shows `Agent` in its list, but calling it there yields an error and no new subagent.